The maintainer of an internal Python library at a network-equipment maker gets a ticket: support both of Anthropic's new 5.2 models. She starts sketching two request builders, one for each.

One builder is enough. Claude Fable 5.2 and Claude Mythos 5.2 have the same capabilities, requests to them follow the same rules, and they treat thinking blocks alike. In her library, the model ID becomes a setting:

```python
model = "claude-fable-5-2"   # Claude Fable 5.2
model = "claude-mythos-5-2"  # Claude Mythos 5.2
```

The differences are availability and rate limits. Claude Mythos 5.2 is open only to organizations verified through Anthropic's verification programs, and it shares one combined rate limit with Claude Mythos 5.1 and Claude Mythos 5. Claude Fable 5.2 needs no access approval on the Claude API and has a rate limit of its own.